A resent Create a plugin request works as its own test in the Plugins API on Claude Platform. When the first create ended in a `5xx`, lost its response, or returned an error that might follow your own retry, send the same create once more and read the reply. Because a marketplace normally holds only one plugin with a given name, the reply shows whether the first attempt made it. The exception is `registration_pending`, where the plugin was created and the create should not be sent again.